**Q: I'm giving my background agent persistent memory for the first time. What should actually go in it?**

Anthropic's guide "Building always-on agents" (William Hu, November 13, 2026) recommends four types of content: user instructions, user notes, past messages, and task progress. An always-on agent works in brief runs separated by long stretches asleep, so memory is what keeps those runs continuous.

User instructions get specific handling. Anything the user says about how the agent should behave is saved in its own file, and that file is loaded at the start of every run. The guide's reason is that the user won't always be around to steer the agent, so the instructions have to carry over from one run to the next.